**Working at practice level only in ip-legal**

A practitioner using the ip-legal plugin from Anthropic's claude-for-legal repository may want to work without any client matter selected, using only practice-level context. The plugin tracks the current matter on the `Active matter:` line of the practice-level CLAUDE.md, so detaching means writing `none — practice-level context only` on that line, a change it confirms with the user. The matter-workspace skill does this through its `none` subcommand:

```
/ip-legal:matter-workspace none
```